The AppArmor profile for Ubuntu is provided in the Claude Code docs for use with Bash sandboxing, the feature that runs Claude's shell commands inside limits set by the operating system. It appears on the "Troubleshoot Bash sandboxing" page, the same place where you look up error messages from commands that fail after sandboxing is on. On Linux, enabling Bash sandboxing takes two installed packages followed by the `/sandbox` command in Claude Code, where you choose a sandbox mode.